**Postmortem: three mistakes in a debugging script for Claude Managed Agents streams**

An engineer wrote a shell script to watch a Claude Managed Agents (beta) session with live previews, the `event_start` and `event_delta` events that expose assistant text during generation. It took three fixes to work.

**Mistake 1: assuming the session remembered the option.** The web app already received previews for the session, so the script requested the plain path `/v1/sessions/{id}/events/stream` and got buffered events only. Opting in happens on each stream connection separately. The script's own request needed the `event_deltas[]` query parameter, just as the app's Python code passes it:

```python
stream = client.beta.sessions.events.stream(
    session_id=session.id,
    event_deltas=["agent.message"],
)
```

**Mistake 2: bare brackets.** The engineer appended `?event_deltas[]=agent.message` to an unquoted URL. A shell reads `[]` as a glob pattern. Quoting the URL solves it, and so does percent-encoding the brackets as `%5B%5D`:

```
/v1/sessions/{id}/events/stream?event_deltas%5B%5D=agent.message
```

**Mistake 3: asking for tool events.** Hoping to watch tool calls form, the engineer added a second parameter with the value `agent.tool_use`, and the server answered with a 400. The parameter accepts `agent.message` and `agent.thinking` and nothing else. The same 400 status is returned when a request holds more than 100 values.

**Final form.** The parameter is repeated once for each type to preview:

```
/v1/sessions/{id}/events/stream?event_deltas%5B%5D=agent.message&event_deltas%5B%5D=agent.thinking
```

**Follow-up.** The script now rejects any type outside the two accepted values before it sends the request.